Chefs using a menu-costing app start a calculation with Claude in the afternoon, then leave for a five-hour dinner service. To protect the half-finished cost sheets, the developer added a timer that sends a dummy request every few minutes.

The timer can go. Claude's code execution tool runs in a container, and about 5 minutes of inactivity causes that container to be checkpointed rather than thrown away. When the chef returns, the app sends its next request with the saved ID in the top-level `container` parameter, and the container is restored with its files. In the Python SDK, the ID comes from an earlier response: `container=response1.container.id`.

Restoring works only inside the 30-day window that starts when the container is created. After that the container has expired, a request naming it returns an error, and the app must omit `container` to get a new one.